Treatment summaries at a dialysis provider will be drafted by Claude in Microsoft Foundry, and they contain protected health information (PHI). The developer assumes that the right move is to ask for zero retention, and perhaps to stack a health-data arrangement on top of it.

One arrangement is enough. For PHI, the provider should use HIPAA readiness, and legacy zero data retention (Legacy ZDR) isn't needed as well.

Eligibility on Foundry requires a Business Associate Agreement (BAA) with Anthropic, the HIPAA configuration enabled on the Azure subscription and, for deployments hosted on Azure, a BAA with Microsoft. The Anthropic account team takes the request for the configuration.

HIPAA readiness has limits. Claude Code through Microsoft Foundry falls outside it, and there are further exclusions, so the developer should read "What HIPAA readiness does not cover" before the first summary is sent.